**The event stream: two habits to drop**

The event stream delivers a Claude Managed Agents (beta) session's events to your client, and two ways of using it break under async tools, where the agent keeps working while calls run. First, `agent.message` events aren't guaranteed for all of the agent's text, so don't depend on that event. Second, skipping earlier events on reconnect hides the calls that the agent made while your client was away. Those calls still need answers from your client.